**A scan concern fits no known code, or the code has hyphens**

Two surprises can break a lookup table of plugin scan concerns built on the Claude Enterprise Plugins API. First, a `warn` or `fail` scan may flag something outside the named categories, perhaps a concern added after the documented list; `content_scan.reason` then reads `other`. Second, a value such as `guardrail-tampering` may arrive where `guardrail_tampering` was expected. Underscores are the standard spelling, and hyphens replace them when the request sends the `ce-plugins-2026-09-01` beta.